# Worked example: when did the defaults last change?

An administrator at a Claude Enterprise organization gets a question from a developer. The organization uses `rbac_groups` mode, and the developer is not in any RBAC Group named in `rbac_group_order`, so the developer receives the default Claude Code managed settings. The developer asks when those settings last changed.

The administrator answers it with the beta Claude Code Managed Settings API. For a credential, she uses an organization-level Admin API key with the `read:claude_code_managed_settings` scope, which is what the endpoint accepts. With the key stored in `ANTHROPIC_API_KEY`, she runs:

```bash
curl https://api.anthropic.com/v1/organizations/claude_code/managed_settings/rbac_group_default \
    -H 'anthropic-version: 2026-10-21' \
    -H 'anthropic-beta: ce-claude-code-managed-settings-2026-10-06' \
    -H "Authorization: Bearer $ANTHROPIC_API_KEY"
```

She could have skipped `anthropic-version`, an optional string header. She could not have skipped `anthropic-beta`, which is required and is typed as an array of AnthropicBeta values.

Suppose the response has status 200 and this body, where `"foo": "bar"` stands in for real settings:

```json
{
  "settings": {
    "foo": "bar"
  },
  "type": "claude_code_rbac_group_default_managed_settings",
  "updated_at": "2019-12-27T18:11:19.117Z"
}
```

The answer is in `updated_at`, a date-time string in RFC 3339 format that states when the default settings last changed. Here it gives 27 December 2019 at 18:11:19.117 UTC. Had the field been `null`, the administrator would have told the developer that the organization has no default settings set.